**`claudeMdExcludes` and the managed CLAUDE.md in Claude Code**

`claudeMdExcludes` is the Claude Code setting that lets developers skip chosen CLAUDE.md instruction files, but it has no power over the managed CLAUDE.md that an organization deploys for all users on a machine. The managed file can still be absent from a session. If a developer starts Claude Code with CLAUDE.md loading turned off altogether, the managed content is not loaded either. For this reason the managed file serves as guidance, and rules that must hold are enforced through managed settings such as `permissions.deny`.